`USER_EXAMPLES` is the list that holds optional "golden examples" in the Claude Cookbook recipe "Generate synthetic test data for your prompt template", written in Python. It starts empty. Each entry is a dictionary that maps every template variable name to an example value. The lines that ask you to type those values with `input()` ship commented out, so nothing is requested unless you enable them.

```python
USER_EXAMPLES = []
# if input("\nDo you want to provide an example value for your variables? (y/n): ").lower() == 'y':
#     example = {}
#     for var in variables:
#         example[var] = input(f"Enter an example value for {var}: ")
#     USER_EXAMPLES.append(example)
```